50,000 input tokens is the lowest trigger that the Claude API allows for server-side compaction, the beta enabled with `compact-2026-01-12`. The floor matters when a tool runner moves from `compaction_control` in the `anthropic` Python SDK 0.x to 1.x. An old `context_token_threshold` of 100,000 transfers unchanged, while anything under the floor becomes 50,000. The number goes in `trigger` `value` of the `compact_20260112` edit.

```python
runner = client.beta.messages.tool_runner(
    ...,
    betas=["compact-2026-01-12"],
    context_management={"edits": [{"type": "compact_20260112", "trigger": {"type": "input_tokens", "value": 100_000}}]},
)
```